**Troubleshooting guide: three integration problems and Anthropic's advice**

The entries below draw on "How to integrate APIs seamlessly", an Anthropic article dated October 27, 2025.

**Symptom: 401 errors appear in the middle of a workflow.**
Authentication tokens can expire during critical workflows and trigger 401 errors. The article suggests pasting the vendor's API documentation into Claude.ai, the web interface for Claude, and asking about it. It says the result is concrete implementation guidance on token expiration, refresh logic and credential rotation (replacing keys or secrets with new ones), without the need to read through pages of vendor documentation.

**Symptom: update delivery is unreliable or slow.**
The likely gap depends on the method in use. Webhooks, which are notifications sent by the provider, give immediate updates, but they require three pieces of work: webhook validation, idempotency handling so that a repeated event does no extra harm, and retry logic for failed deliveries. Polling, where the client checks the API repeatedly, is simpler to implement, but it increases API calls and introduces latency.

**Symptom: the provider released a new API version with a different schema.**
A schema is the structure of the data that the API exchanges, and changes to it can break a production integration. According to the article, Claude Code, Anthropic's agentic terminal tool, can analyze how the schema differs between API versions. It can then generate migration code that keeps backward compatibility in place during the transition period.